Two naming requests reach a beverage company's legal team on the same day: one for a weekend pop-up stand, one for a product line with a national television campaign. The finance director asks whether both need the same outside legal work. The `/ip-legal:clearance` skill in the ip-legal plugin of Anthropic's claude-for-legal repository always recommends a full clearance opinion from registered trademark counsel, whatever its first-pass triage found. That opinion is scaled to the investment the mark will carry. In the skill's words: "A mark you'll put on a product line and a Super Bowl ad carries more weight than a mark for a one-off pop-up." Both names therefore get the recommendation, at different scales. The recommendation is constant because the skill is a triage, and it warns that clients have been sued over marks that passed a knockout search.